**Porting an async tools client from Python to Java, PHP, C# or Go**

A team with a working Python client for Claude Managed Agents (beta, header `managed-agents-2026-04-01`) may need the same client in another SDK language. With async tools, the setting that lets an agent continue working while its tool calls run, two field names change spelling:

| Field | Java, PHP | C#, Go |
| --- | --- | --- |
| `async_tools` (session creation) | `asyncTools` | `AsyncTools` |
| `evaluated_permission` (tool call event) | `evaluatedPermission` | `EvaluatedPermission` |

The Python original turns the feature on like this:

```python
session = client.beta.sessions.create(
    agent=agent.id,
    environment_id=environment.id,
    async_tools={"type": "enabled"},
)
```

Carry three behaviors over unchanged.

*Creation.* The ported client must set the field in the create request, since an existing session's setting can't be changed. Async tools can add runtime and token costs. The snippet sets no session budget, and one can't be attached afterward, so a port that wants a cost limit puts the budget in this request.

*Dispatch.* The client reads an open event stream. For an allowed `agent.custom_tool_use` call, it starts the tool and sends `user.custom_tool_result` once the tool completes. When the permission field on an `agent.tool_use`, `agent.mcp_tool_use` or `agent.custom_tool_use` event is `ask`, it reviews the call and sends `user.tool_confirmation` with the decision. A Go port makes that check on `EvaluatedPermission`, and a PHP port on `evaluatedPermission`.

*Reading.* Neither a running tool nor a pending review should stop the client from consuming the stream.

Install the latest version of the target SDK before testing, because async tools require it (or the latest CLI). The session also needs an agent environment, passed above as `environment_id`.